**How to gate a refund tool in Python when using async tools on the Claude API**

With async tools, a result can arrive long after its call, and Claude keeps working while it waits. It can therefore call a refund tool before the refund's approval exists. These steps put the gate in your own code.

1. Keep a record of approvals, and fill it from the approver or the checking system itself. Nothing that Claude sends, and no text that a tool passes on, may write to it.
2. Give the tool an ID as its only input. Look up the amount and the payee in your own record of the refund instead of accepting them from Claude's call.
3. Refuse the call until the record shows that the approval passed.

The function behind an `issue_refund` tool then looks like this:

```python
# Your approval system fills this store. Nothing in the conversation can write to it.
approved_refunds: set[str] = set()


def issue_refund(refund_id: str) -> dict[str, str]:
    # Runs when Claude calls the issue_refund tool.
    if refund_id not in approved_refunds:
        return {
            "status": "failed",
            "content": f"Refund {refund_id} has no approval on record. Nothing was paid.",
        }
    # Your payment code goes here. Pay each refund only once.
    # Take the amount and the payee from your own record of the refund.
    return {"status": "completed", "content": f"Refund {refund_id} is paid."}
```

4. In your agent loop, copy the returned `status` and `content` into the `tool_result` block for that call.

With the store empty, `issue_refund("refund_2abc3def")` returns `status` `"failed"` and pays nothing. Once the approval system has added that ID, the call reaches the payment code, which must pay each refund a single time, and returns `"completed"`.